**Specifically, which credentials does the OneSignal plugin upload for me, and which ones are only guided?**

The credentials skill of the OneSignal plugin for Claude Code treats the two groups differently. It uploads three things to OneSignal: an APNs .p8 key for Apple push, a Firebase FCM (Firebase Cloud Messaging) service-account JSON, or a web Site URL. For three other items it gives guided setup: Safari certificates, the SPF, DKIM and DMARC DNS records used for email, and SMS sender registration. To start an upload, you can ask Claude something like "Upload my APNs .p8 key to OneSignal", which is one of the plugin's suggested prompts.